"Estimated" is an acceptable label for the first dollar figure attached to a Claude API latency test. The figure combines two inputs. One is token counts, taken from the application's logs or from its code. The other is the current published Claude API pricing, looked up before any dollar amount is quoted. This expected cost is presented for approval before the first billed run, since timing a change spends real API money.